Keiko, an operations lead at a bike-share company, gave one Slack channel its own @Claude settings and expected them to replace everything from above. Instead, some company settings vanished while others kept showing up alongside hers. The config-guide skill in Anthropic's claude-tag-troubleshoot plugin explains why: inheritance between agent scopes, the overlays bound to a channel or workspace, is per-field, not all-or-nothing. Along the chain from channel to workspace to the org-level agent, each field combines in its own way. Custom instructions are concatenated. Skills and plugins form a union. Default GitHub repos, default environment and default model are first-non-empty, meaning the most specific scope that sets a value wins. Identity profiles are an additive union, and memory is never inherited. Keiko has to check the rule for each field she changed.